**My mental model is that Claude does all its reasoning at the start, then runs through the tool calls on autopilot. Is that how the Claude API works?**

That covers only part of it. Claude can think before its first tool call, and with interleaved thinking it can also think between calls. Interleaved thinking means that Claude reasons about each tool result before choosing the next step. Take a coding agent that runs a test tool: when the failure output comes back, Claude can reason about it and then decide which tool to call next.

With adaptive thinking (`thinking: {"type": "adaptive"}`), where Claude determines when and how much to think, interleaving is automatic. Legacy manual extended thinking needs the `interleaved-thinking-2025-05-14` beta header, on a model that supports it.